**Plugin hooks that need Node.js in Claude Code**

A Claude Code plugin hook that runs `node` needs Node.js installed and reachable on the `PATH`. The `PATH` that counts belongs to the terminal where you launch `claude`. If Node.js is missing, install it. If it is already installed, put it on that terminal's `PATH`. The symptom of either gap is this line in the hook's stderr in the transcript:

```text
/bin/sh: node: command not found
```